**`auto` or `always_ask`: what's the rule for choosing per tool?**

In Claude Managed Agents (beta), each tool has a `permission_policy`, and `auto` is the recommended value for most tools. Move a tool to `always_ask` if either of these conditions holds:

- The tool makes changes outside the sandbox that you cannot undo.
- Text relayed from an end user should not, on its own, be enough to make the tool run.

Suppose a tool permanently removes a record in your own system. That change can't be reversed, so it belongs on `always_ask`. The same goes for a tool that a customer's message alone shouldn't trigger. The field is `permissionPolicy` in Java and PHP, and `PermissionPolicy` in C# and Go.